A travel-booking company runs its itinerary builder for customers on several clouds. The developer copied one Claude Fable 5.1 model string into every deployment's config and now suspects that the Amazon Bedrock deployments need something different.

Claude Fable 5.1 has three IDs, and the platform decides which one applies:

- `claude-fable-5-1` is used on the Claude API, Microsoft Foundry, Claude Platform on AWS, and Claude Models on Google Cloud, both Google managed and Anthropic managed.
- `anthropic.claude-fable-5-1` is used on Amazon Bedrock.
- `global.anthropic.claude-fable-5-1` is used on Amazon Bedrock (bedrock-runtime).

Running on AWS does not by itself call for a prefix, since Claude Platform on AWS takes the plain ID. The fix is to store the model string per platform and give the two Bedrock variants their prefixed forms.